**I've seen one Claude Code plugin fail with "corrupt manifest file" and another with "invalid manifest file". Aren't those just two wordings of the same error?**

They share a stage but name different checks. With both `Plugin <name> has a corrupt manifest file` and `has an invalid manifest file`, Claude Code fetched the plugin and then failed to read its manifest, the file `.claude-plugin/plugin.json`.

* `corrupt manifest file`, followed by `JSON parse error:`, means the file isn't valid JSON.
* `invalid manifest file`, followed by `Validation errors:`, means the file parses but fails the schema. A missing required field, for example, produces `name: Invalid input`.

In either case the plugin can't be installed until its author fixes the file.